**Reading `stop_reason` `max_tokens` as a combined total**

`max_tokens`, when it appears as the `stop_reason` of a Claude API response, reports on a sum: the thinking plus the answer text reached the request's `max_tokens` limit together. The two have no separate allowances. If the reasoning was needed, set a higher limit, because a value chosen to fit just the answer is often too small once Claude thinks about a hard request. If it wasn't needed, lowering effort is the better fix.